**Several MCP servers, one oversized Claude API request**

Connecting a few MCP servers to an agent can push its tool schemas past roughly 10K tokens fast, even though most tasks call only a handful of those tools. At that size it pays to stop sending every definition in full and let the seldom-called ones load on demand. On the Claude API this is done with tool search, marking the rarely-used tools with `defer_loading`. An agent whose schemas total well under 10K tokens should skip this, because searching for tools would add a step without a saving.